Live technical demonstrations, answers to the community's top developer questions, and implementation patterns for production-ready Claude use cases on Google Cloud make up the content of each session in a webinar series run by Anthropic and Google Cloud. Sessions are organized so that each one addresses a specific implementation topic. The series is called "Build faster with Claude on Google Cloud".